`https://aws-external-anthropic.{region}.api.aws/v1/...` is the URL pattern for Claude Platform on AWS, the Anthropic-operated route to the Claude API through AWS infrastructure. The `{region}` placeholder sits inside the hostname, between `aws-external-anthropic` and `api.aws`, and stands for the AWS region. That region is a required client setting, supplied as a constructor argument or through the `AWS_REGION` environment variable, and no default fills it in.